A security engineer who is comfortable with logs and detections keeps postponing a small interface change to his team's tool because front-end work always bogs him down. Jackie Bow, technical lead of Anthropic's Detection Platform Engineering team, had a similar task while building CLUE, her team's detection and response platform. She asked Claude Code to add a button to the CLUE interface and expected the familiar slog of JavaScript frameworks and CSS debugging. By Anthropic's account, Claude Code implemented the feature immediately and did it better than she would have. Bow named this as the moment her perception shifted: "That was when I realized I'm not bound by my own technical limitations anymore. I can build whatever I can think of." Her approach to the button was to ask Claude Code for it directly.